An expense-report agent signs in to each user's travel-booking tool through an MCP server that uses OAuth. It runs on Claude Managed Agents (beta), with the credentials kept in a vault. The developer wrote one script to renew those credentials and another that checks repeatedly whether anything about the vaults has changed.

The May 6, 2026 release of Claude Managed Agents added a capability for each script's job.

First, background refresh became supported for vault credentials of type `mcp_oauth`. The release named only that credential type, and it is the one this agent uses.

Second, webhooks became supported, with event types that include vault lifecycle events as well as session lifecycle events. The developer subscribes to the vault events in place of the repeated checks. Requests to Managed Agents endpoints continue to need the `managed-agents-2026-04-01` beta header.